The type assertion `block.AsAny().(anthropic.BetaCompactionBlock)` tells a Go program whether a content block is a compaction block. It is applied to each element of `resp.Content` after a `client.Beta.Messages.New` call that uses the Claude API's beta compaction feature in the Anthropic Go SDK. The block's summary can hold secrets, so it should be neither shown nor logged. The loop below discards the value with `_` and prints only a fixed label.

```go
for _, block := range resp.Content {
    if _, ok := block.AsAny().(anthropic.BetaCompactionBlock); ok {
        fmt.Println("compaction block")
    }
}
```